**Checking one context option, not the whole group**

Dmitri runs a research agent for a market-analysis firm, and his code relies on the context-management option named `compact_20260112`. The model is chosen in a config file. He wants a startup check that the chosen Claude model supports that exact option, rather than finding out during a long run.

The Get a Model endpoint of the Claude Models API, `GET /v1/models/{model_id}`, gives that detail. In its example response, `capabilities.context_management` has an overall `supported` flag plus three separate entries, each with its own flag:

```json
"context_management": {
  "clear_thinking_20251015": {"supported": true},
  "clear_tool_uses_20250919": {"supported": true},
  "compact_20260112": {"supported": true},
  "supported": true
}
```

Dmitri's check reads `capabilities.context_management.compact_20260112.supported`. A colleague who depends on `clear_thinking_20251015` or `clear_tool_uses_20250919` reads the flag inside that entry in the same way.